Protected health information (PHI) is kept out of Enterprise Frontier Safeguards (EFS) on Claude Platform by dividing customer traffic between two organizations. The one you run today keeps the PHI traffic and goes without EFS. The other takes the PHI-free traffic, and that is where EFS setup and customer onboarding happen once the terms are accepted. You obtain it through the Verification Portal when the portal offers an organization for customer use, or from your Anthropic account team otherwise. It must be distinct from your internal organization and set to **Customer use**.